Ubuntu and Debian users on x64 or arm64 hardware have a desktop version of Claude they can run, while people on other Linux distributions are waiting on support that Anthropic says will come in the future. The product covering those two distributions is Claude Desktop for Linux, which carries beta status.